A crew-scheduling agent for a regional ferry line works for hours. Every request opens with a fixed book of shift rules followed by a roster that changes, and replies start more slowly as the conversation lengthens.

Prompt caching on Claude Platform reuses a cached prompt prefix from a recent request to reduce processing time and cost. Explicit cache breakpoints let the developer choose exactly what is cached by putting `cache_control` on individual content blocks, here the block that holds the shift rules.

For the slow starts, the Messages API offers message threads. Each request sends only the new messages, which gives long-running agents a faster time to first token, especially in long conversations.